An admin whose Claude Console organization is linked to a parent organization may find nothing in the Console for enabling the Compliance API. That is the normal state for a linked organization without Enterprise Frontier Safeguards (EFS), and the request goes to the manager of the parent organization or to the account team. A different route needs no such request: the Compliance API turns on for an organization upon acceptance of the EFS and Enterprise Data Controls terms.